**Who executes the SQL in a Claude text-to-SQL flow**

Writing the query and running it are separate jobs in the Claude Cookbook notebook "How to make SQL queries with Claude". The `claude-opus-5-5` model returns SQL as a string and never touches the SQLite database in this example. Fetching results belongs to the developer's Python code, which also prints them and must close the connection when done. Those steps use the `sqlite3` cursor's `execute` and `fetchall` methods and the connection's `close` method:

```python
results = cursor.execute(sql_query).fetchall()
for row in results:
    print(row)
conn.close()
```